Branchline, a plugin for Claude that presents a repository's Git history beside the chat, displays three kinds of information. First comes a branch graph that includes tags and HEAD, Git's pointer to the currently checked-out position. Second, it shows how each branch stands against main. Third, it indicates which branches have already been merged and can be removed.